**Installing a skill or checking it into a repository**

A developer who wants Claude to follow a repeatable workflow, known as a skill, can check that skill into their repository. Alternatively, the developer can pick one up by installing it from the plugin directory. These are the two methods that Anthropic's announcement of December 18, 2025 gave for getting started with skills in Claude Code.